**I like strict parsers that fail on anything unexpected. Where does a transparency log verifier have to be lenient instead?**

In three places, for the Access Transparency log served by the Compliance API (beta):

- **Unfamiliar body lines.** A checkpoint may have more lines after the root hash. Ignore those you can't interpret, but leave them in the bytes you verify, because the signature covers them.
- **Foreign signature lines.** Pass over a line that names something other than your origin, or whose key hash you don't hold.
- **Unsupported keys.** Skip any `log_keys` entry whose `algorithm` your code doesn't implement, and do it before parsing that entry's `verifier_key`.

A verifier that stores keys locally also re-reads `GET /v1/compliance/transparency_log/keys` when an unknown `key_hash` appears.